`distinct_connectors_used_count`, `distinct_user_count`, and `unclassified_call_count` share a gap in the Claude Enterprise Analytics API. For dates before December 14, 2026, they leave out most connector use in Cowork cloud sessions, which run in Anthropic-managed environments. The first field is in user activity, inside `cowork_metrics` and `chat_cowork_unified_metrics.sessions`. The other two are given for each connector in connector usage. As a result, a user can have connector calls and zero distinct connectors on the same day.